A yoga studio owner wants a month of captions that sound like her from the first post to the last. On caption seven she stops and says the wording feels stiff.

The social-content-engine skill in Anthropic's small-business plugin has a routine for this, because tone tends to drift toward generic marketing copy when many captions are drafted in one pass. Before drafting, Claude anchors on 2–3 voice markers from the brief, meaning short descriptions of tone such as "casual, friendly, uses light humor." It then re-reads the first draft caption before writing each new one.

When the owner flags a voice mismatch, as the studio owner did, Claude re-reads that caption and flags it as the recalibration point for the remaining drafts.